Microsoft Intune's endpoints are the network check for Claude for Intune, the managed version of Claude for iOS for Enterprise plan organizations. This check applies when employees are signed out right after signing in only while on the company network or VPN. Admins confirm two things about that network: it allows Microsoft Intune's endpoints, and it doesn't inspect the TLS traffic of those endpoints.